**Four convenient numbers to distrust when iterating on a Claude app**

Hill-climbing on an eval, meaning repeated change-and-rerun rounds against fixed cases, depends on measurements of time and money. Each shortcut below has a measured replacement.

| Shortcut | Problem | Use instead |
|---|---|---|
| The report's latency column | It is a mean | The chosen percentile, calculated from `results.jsonl` |
| The runner scaffold's `latency_s` as the full wait | It leaves out retry waits and failed attempts | A separate record of both, whenever retries may feed the slow tail |
| First-party prices on Bedrock, Vertex or another provider | They are not that provider's price list | That provider's per-token prices, asked for or looked up |
| A guessed duration per pass | Nothing was observed | A real run timed end-to-end, then scaled |

The first two rows matter when latency is the goal and configurations are being compared. The last two matter when budgeting the loop.

For the dollar cost of one pass at one rep, start from token counts that were actually recorded. Sum `usage` across all cases in a recent results file, and make a small sample run first if there is no such file. Judge calls belong in the sum when a model does the grading. Price cached reads separately, since they are cheaper than base input.

One rough figure is acceptable in the budget: the allowance for the analysis turns in each round. It is typically small relative to the eval runs.